The bug-report triage agent was Anthropic's test workload for comparing Claude prompt cache durations. It is a small agent, and pauses were inserted ahead of some of its turns to imitate a person's delay. Anthropic ran it on the 5-minute and 1-hour durations and also measured keep-alive requests, the extra calls that keep the 5-minute cache warm. At every setting measured, accuracy remained within run-to-run noise.